Per-user storage, backend functions, sign-in and a large language model (LLM), all "with no keys or configuration": the description of one Claude plugin component says Tiniest Cloud provides these to every app, website, dashboard or report deployed to it. Building such projects and deploying them there is the role of that component, which is called tiny and is part of the Tiniest Cloud plugin in the Claude marketplace on claude.com.